A platform engineer, Dmitri, wrote a small script that decides which models his colleagues may change to in Claude Code. Lately the script has been slow, and switches end with a block whose reason reads `PreModelSwitch hook <name> did not respond before its timeout`, with his hook's name filled in.

His script runs as a PreModelSwitch hook, which Claude Code consults when a model switch is requested. The hook has a time limit, its `timeout`. A hook that gives no answer within that limit blocks the switch, so the session stays on its current model.

Dmitri has two fixes. If the command is hanging, he repairs the command. If it works but needs longer, he raises the `timeout` of that hook. After either change, he requests the model switch again.